**The quote is $300 and the user goes quiet**

After seeing a $300 estimate for iterating on their Claude API app against an eval, a user is reluctant to approve it. The plan can shrink in several directions. Rounds can be cut, each pass can be repeated fewer times, a model-graded eval can switch to a less expensive judge, or the case list can be narrowed to the cases that discriminate, with a full-set confirmation afterwards. The user chooses among these four cost levers of the eval hill-climb, and the loop then keeps the same cases in every round by default.